**Q: How small can my "keep this change" threshold be when tuning a Claude app against an eval?**

No smaller than the noise floor, the amount results move when nothing was changed. One cheap way to see it: during hill-climbing, a no-change control (the unchanged app, scored again alongside a candidate) also estimates the same-environment flip rate, how often outcomes flip with the same code in the same environment. You get that estimate for free, since the control is being run anyway for a fair comparison. Set the keep gate outside that range. A change whose effect is smaller than the noise floor ends up kept or reverted largely by chance.